**The install we're removing from our Claude Enterprise MCP tunnel has its fingerprints recorded. Should I send all of them to the Owner for revocation?**

Filter the list first. Hold back every certificate authority (CA) whose fingerprint you recorded for a remaining install or an added Docker Compose host, and also any new CA that one of them still has to move to. Only the departing install's other fingerprints go to the Owner, who matches and revokes them under **Certificates**. A mistake here is felt at once: as soon as a CA is revoked, requests fail on any install still using it, and they keep failing until an Owner adds the CA again or you replace it.